A new hire at a game studio installs a marketplace add-on for Claude Code that he relied on at his last job. On the studio's setup, its command never shows up.

The add-on is a mod, plugin code that changes what Claude Code does through hooks. Because he installed it from a marketplace, the place to look is the debug log, which he gets by starting the session this way:

```bash
claude --debug
```

The log contains `mods are limited to your organization's by policy (allowManagedModsOnly)`. That message comes from Claude Code's built-in guard and means the studio allows only its own mods, so his was refused. The same text also appears in the transcript, but only in a session that hot-reloads a plugin directory, such as an interactive one started with `--plugin-dir`. The option in parentheses is set by the organization's administrator.